JWT Assertions, defined in RFC 7523, are the option that the Model Context Protocol (MCP) proposal SEP-1046 marked as RECOMMENDED for the OAuth client credentials flow, the flow it proposed for machine-to-machine authorization. SEP-1046, created on 2025-07-23, favored this asymmetric method in keeping with the patterns established by OAuth 2.1. Client secrets remained allowed as the second option. The proposal is Final and records the design as accepted, so the current MCP specification should be checked for authoritative requirements.